**Check files** turns on file frames in Inference hooks, a feature offered only to Claude Enterprise organizations. Once it is on, each file that a file check covers triggers a signed `POST` with `"type": "file"` to the organization's AI security server, the HTTPS service that answers allow or deny. The frame is sent before the file is stored, and Anthropic waits until the server replies or the verdict timeout elapses.